**Does the `"mcp"` lock turn off every MCP server in Claude Code?**

*I set this and expected zero servers, yet some still show up:*

```json
{
  "strictPluginOnlyCustomization": ["mcp"]
}
```

That managed setting blocks two sources only: Claude Code stops loading MCP servers from `~/.claude.json` and `.mcp.json`. It keeps loading servers from `managedMcpServers`, claude.ai connectors, servers passed with `--mcp-config`, and servers from plugins. Skills-directory plugins, the plugin folders under `~/.claude/skills/` or `.claude/skills/`, are the exception and don't load.

If your organization also deploys `managed-mcp.json`, that file's exclusive control decides which servers load. To reject the CLI flags that sideload MCP servers for a single run, add the `disableSideloadFlags` managed setting.